**How do I tell CRM data from chat in Claude Tag's deal answers?**

I've run sales teams for years, and I don't like summaries that blend logged facts with things a rep said in passing. Does Claude Tag mash them together?

**Answer:** It uses both but tells you which is which. Claude Tag (Claude working in a team channel as @Claude) draws on the connected CRM record and on your team's conversation about the account in that channel. Its answer states which part came from the record and which part came from the conversation. Keep in mind that the record itself can lag. A call from yesterday may not be logged yet, so look at the last activity in the record before you share the answer.